A restaurant booking agent streams Claude's responses and uses strict tool calls for its reservation function. Its code creates the booking when it sees the tool block close. In testing, the arguments sometimes land in one piece at the end, and one run waits for a closing event that never comes.

Both behaviors are possible when streaming a strict tool call on the Claude API. The input might arrive all at once at the end of the call. The `tool_use` block, which holds the call, can also stay open with no `content_block_stop` event, and no block follows an open block.

The closing event is therefore the wrong trigger for execution. The agent should read on to the `message_delta` event, check `stop_reason`, and run tool calls only when the stop reason is `tool_use`. With any other stop reason, it makes no reservation.